**What does "folding the returns subagent" actually look like in the support-desk example of single-agent-loop-kit?**

In the recorded example run in Anthropic's GitHub repository anthropics/single-agent-loop-kit, the variant called v1 moved the work of the returns subagent into the main agent. Two things took its place. A returns skill is loaded on demand, and the main agent makes the tool calls itself, using `get_order`, `check_return_eligibility` and `create_return`. The run's one-line note of what changed is stored at `examples/support-desk/example-run/results/v1/change.md`, in the same folder as the results for the returns fold.